A well-specified first turn gives Claude Opus 4.8 the task, the intent, and the relevant constraints before work begins. This matters in coding agents that limit required user interactions, and it suits a model that is more autonomous than prior models. A clear and accurate description can help maximize autonomy and intelligence while minimizing extra token usage after user turns. Ambiguous or underspecified prompts spread progressively over multiple turns tend to reduce token efficiency and sometimes performance.